**Turning a generated report into a hosted page**

Marta's agent, written with the TypeScript Agent SDK, produces a sales summary as `report.html` every Friday, and she copies the file to a web server by hand. The SDK's `Artifact` tool (input type `ArtifactInput`) covers this job. It publishes a local `.html` or `.md` file as a hosted artifact page, and it can also list the user's published artifacts. Leaving out `action` or passing `"publish"` publishes the file named in `file_path`, which a publish requires:

```json
{ "action": "publish", "file_path": "report.html" }
```

Marta has two things to check first. The tool is off by default in Agent SDK sessions, even though its types are exported. Publishing also requires every condition in Claude Code's artifacts availability table, and a session authenticated with an API key does not meet them.